`ma-diligence-columns.md`, the M&A column reference of the tabular-review skill in Anthropic's claude-for-legal repository, suggests extra columns for government contractors, real estate and regulated financial targets. Government contractor deals add novation consent requirements, flow-down clauses, security clearance and FAR/DFARS citations. Real estate deals add renewal options, rent escalation, CAM provisions, subordination and estoppel requirements. Regulated financial deals add regulatory approval conditions, capital requirements and FINRA/SEC filing triggers. The additions extend the default "M&A Diligence — Standard" schema.